`webhook:read:admin` and `webhook:write:admin` are the two required scopes listed in the Zoom plugin's webhooks subscriptions reference, part of Anthropic's `knowledge-work-plugins` repository. Each scope is tied to one kind of operation on Zoom webhook settings. The first, `webhook:read:admin`, covers viewing those settings, while the second, `webhook:write:admin`, covers modifying them. The Zoom plugin is partner-built and helps Claude plan, build and debug Zoom integrations.